`GET /v1/organizations/spend_limits/effective`, the Claude API's beta List Effective Spend Limits endpoint for Claude Enterprise organizations, answers a successful request with HTTP 200 and a JSON object that has two top-level fields. `data` is an array of spend summary rows, one for each member and period for which the member resolves a spend limit. `next_page` is a string or `null`; its string value is an opaque cursor that goes into the `page` query parameter of a later request.